**`ClassName: message` error results**

`ClassName: message` (TypeScript: `Error: message`) is the format Claude reads when a browser driver member raises an exception that is neither `ToolError` nor `ToolsetUsageError`. It arrives as an error result, and the run continues. The beta browser toolset in the Python and TypeScript SDKs doesn't hide local paths in that text. For control over the wording, catch exceptions inside your members and raise `ToolError` with your own text, or throw it in TypeScript.